**Which models labeled the chats in Anthropic's AI Fluency Index?**

Two models, each with its own job. Claude Sonnet 4 handled behavioral classification, deciding whether each of 11 AI fluency behaviors was present or absent in a conversation, with one binary classifier per behavior. Claude Haiku 3.5 handled language detection. The AI Fluency Index, Anthropic's report of February 23, 2026 on how people build AI collaboration skills, covered 9,830 multi-turn Claude.ai conversations from January 20–26, 2026, and it compared behavior rates across English, French, Spanish, Chinese, Japanese, and German.